An undergraduate working on a functional equation has finished case A and is stuck on case B. He wants concrete questions to ask rather than more staring.

The math-olympiad skill, from the math-olympiad plugin in `anthropics/claude-plugins-official`, lists three checks for being stuck on the hard case of a split proof about a function f:

1. What does case B's hypothesis imply about f at other inputs?
2. Is there a different pair (a,b) to plug into the governing equation?
3. Are you proving too much? A cleaner contradiction needs less machinery.

These belong to the skill's advice to step back before grinding through a resistant case. The hard case's hypothesis often implies something strong about an intermediate object not yet examined, and using that directly may remove the split.